**Q: My understanding was that remote MCP servers only work on Anthropic's own Claude API, and that the Google Cloud offering lags behind. Still accurate?**

Not for Claude Models on Google Cloud (Anthropic managed). It has the same MCP connector listing as the Claude API: beta, all models, available through both the Messages API and Managed Agents. The MCP connector is the feature that lets Claude call tools on remote Model Context Protocol servers without you implementing an MCP client.

The beta headers match as well. On either platform, a Messages API request sends any one of these three:

- `mcp-client-2026-11-21`
- `mcp-client-2026-09-15`
- `mcp-client-2025-11-20`

The list is shorter on Claude Platform on AWS and Microsoft Foundry, where `mcp-client-2026-09-15` is not among the listed headers.